**I manage laptops for our engineering org. People use the Code tab in Claude Desktop rather than the terminal. How can I push proxy settings to those sessions centrally?**

Use Claude Code's managed settings, which you deploy either through MDM (mobile device management) or as a file. Add the proxy variables, or `NO_PROXY`, to the `env` block, and they apply to your organization's local Code tab sessions. Developers need Claude Desktop v1.44121.0 or later.

```json
{
  "env": {
    "NO_PROXY": "git.example.com"
  }
}
```

Two cautions apply. On a computer with no Claude Code managed settings yet, also set `parentSettingsBehavior` to `"merge"`. On Windows, creating a managed settings file removes developers' WSL sessions until you allow them.